**Q: I'm SSH'd into a remote box and logging in to Claude Code. No browser shows up on my laptop, and the link wraps over several lines so I can't click it. Am I stuck?**

You aren't. Press `c` at the login prompt to copy the OAuth URL, the sign-in link, to your clipboard, then paste it into a browser yourself. That key is the fallback whenever the browser doesn't open automatically, and it also handles a URL that wraps across lines in a narrow or SSH terminal.

Remote and SSH sessions add another possibility: the browser may have opened on the wrong machine. Copy the URL displayed in the terminal and open it in the browser on your local computer.